**Troubleshooting interactive visuals that Claude builds in Claude.ai chats**

These entries cover the case where you ask Claude on Claude.ai for a canvas to manipulate, such as a scatter plot with draggable points and a fitted regression line.

**Claude gave me a ready-made demo instead of an empty canvas.**
Check the wording of your request. A prompt built on a plain "explain" tends to yield a pre-loaded demonstration for watching. Rephrase with verbs of interaction: say that you want to "mess with" the points, "watch what happens," and "feel why." Claude reads that language as a request for a blank canvas you control.

**The visual is nearly right, but something is missing.**
Tell Claude what to adjust, and it redraws. You might ask for a second variable, a simpler version, or a toggle for a concept that the first pass left out. This back-and-forth is how you reach a version that fits what you are trying to understand.

**The influence halo grows around a point that lies on the line.**
This is the intended behavior in Claude Academy's regression example. The influence toggle marks the point that the fit depends on most by drawing a halo around it. That is separate from the question of how far off the point is, so a point dragged to the edge gets a larger halo even while it sits exactly on the line.

**I want the visual outside this conversation.**
Hover over the visual to bring up its options. Use copy as image to drop it into your notes, or Save as Artifact to keep the canvas interactive for later.